**Q: The VM for my Claude Code cloud session got reclaimed. How do I get back in, and how much will still be there?**

Open the session again from claude.ai/code, and a fresh VM is provisioned for it. This applies to Anthropic-hosted environments, where VMs are reclaimed after inactivity or at most 30 days after creation.

Two things come back: your conversation history, and tracking of any MCP tasks that are still running on a connector.

Other background work that was running or pending isn't restored, including shell commands, subagents, and session-scoped scheduled tasks. Files that existed only on the reclaimed VM are also lost, which covers unpushed commits and file edits.